**Middleware support in the Anthropic AWS package for TypeScript: which version?**

Version 0.4.0. That release of the AWS SDK package in Anthropic's TypeScript SDK repository (`packages/aws-sdk` in `anthropic-sdk-typescript`) came out on 2026-06-05 and added client support for middleware. It was one of two features in the release; the other marked Claude Opus 4.1 as deprecated. The previous version, 0.3.0 from 2026-05-11, had introduced the AWS client for Claude Platform on AWS, so a project still pinned to 0.3.0 predates the middleware addition.